**Hi! I'm wiring MCP into a Java service that talks to Claude, and I can't find any MCP helper classes after installing the SDK. Am I missing something obvious?**

You're missing one artifact. The Anthropic Java SDK keeps its client-side MCP helpers in an add-on called `anthropic-java-mcp`, separate from the core `anthropic-java` library. Keep the core library and add the helper beside it, with matching version numbers. In Gradle:

```kotlin
implementation("com.anthropic:anthropic-java:3.27.0")
implementation("com.anthropic:anthropic-java-mcp:3.27.0")
```

In Maven, the add-on is a second `<dependency>` with group `com.anthropic`, artifact `anthropic-java-mcp` and version `3.27.0`. The add-on has its own Java version requirement, so check that separately from the core library's Java 8 minimum.